**Manager, responder, observer: team roles in the PagerDuty API**

A user joining a PagerDuty team is given one of three roles: `manager`, `responder` or `observer`. The role travels in the body of a PUT to `/teams/{id}/users/{uid}`, and a DELETE on that path takes the user off the team.

```
PUT /teams/{id}/users/{uid}
{"role":"manager"|"responder"|"observer"}
```

To see who holds which role, call `GET /teams/{id}/members`. Linking an escalation policy to the team, or unlinking it, goes through `PUT/DELETE /teams/{id}/escalation_policies/{eid}`, per Anthropic's pagerduty-api skill in the claude-tag-plugins repository.